**Q: Do I put the setup token in `.env` next to the tunnel ID? First time deploying a Claude Enterprise MCP tunnel with Docker Compose.**

The "Setup token" option has you paste the token at a prompt inside a subshell. Run this in bash or zsh from the deployment directory:

```bash
(
  printf 'Setup token: '; read -rs API_TOKEN; echo
  export API_TOKEN
  docker compose run --rm -T -e API_TOKEN setup </dev/null
)
```

The setup component writes its certificate authority (CA) and the proxy's server certificate into `data/`. A CA that is already in `data/` is kept. The token lets setup add the CA through the tunnel certificate API, which is in beta. Have an Owner revoke the token as soon as setup passes, because its holder can add or revoke a CA on the tunnel until it's revoked or expires.